**Two teams are contributing custom tools to the same Claude Managed Agents agent, one for the database and one for object storage. How should we agree to name things?**

Put the resource at the front of each name. When custom tools in Claude Managed Agents (beta) span multiple services or resources, the recommended practice is meaningful namespacing, as in `db_query` for the database and `storage_read` for storage. The prefix keeps Claude's tool selection unambiguous as your library grows, which matters when both teams add similar operations. Two prefixes are unavailable for new tools, `mcp__` and `ant__`, and so are built-in tool names such as `read`; using any of them returns a 400 error.